**Q: Claude Enterprise custom roles: can I grant just one settings page instead of a whole admin area?**

No. On the Permissions tab of the custom role editor, you set each admin permission area to one of three levels:

- **No access:** the area doesn't appear in the member's organization settings.
- **Can view:** read-only access to the area.
- **Can manage:** full read and write access, which includes view access.

Within an area, you grant all of View or all of Manage, and individual pages or settings can't be granted or restricted. Billing is an example: either level opens both the Billing page and the Usage page together. These levels take effect only for members whose role is set to "Custom."